**Which socket events make the Zoom RTMS example bot reconnect**

A closed socket starts a reconnect in the Zoom plugin's RTMS (Real-Time Media Streams) bot example, and it does not matter whether the signaling or the media WebSocket closed: one handler serves both and eventually calls `connect()` again. An `error` event behaves differently, since its listener prints the message and does nothing more. The code that wires up these listeners, in Anthropic's knowledge-work-plugins repository, is the `setupReconnectionHandlers()` method of `ResilientRTMSConnection`, using a handler factory named `handleDisconnection`.

```javascript
this.mediaWs.on('close', handleDisconnection('MEDIA'));

this.mediaWs.on('error', (error) => {
    console.error('[MEDIA] Error:', error.message);
});
```